**Empty `tool_references` from the Claude API's tool search tool. Bug? Failed call?**

Neither. An empty array is the normal result when a search matches none of your tools, and the API doesn't treat it as an error. The block has the ordinary success type, `tool_search_tool_search_result`, with nothing in the list of discovered tools:

```json
{
  "type": "tool_search_tool_result",
  "tool_use_id": "srvtoolu_01ABC123",
  "content": {
    "type": "tool_search_tool_search_result",
    "tool_references": []
  }
}
```

A search that actually failed looks different: its `content` has the type `tool_search_tool_result_error` and carries an `error_code`. Check `content.type` to tell the two cases apart. As with any search result, keep the empty one in the message history as is, and don't send a `tool_result` for the `srvtoolu_...` ID.